# Worked example: moving an MCP daemon from a client secret to a JWT assertion

A daemon with the client ID `my-service` reaches a Model Context Protocol (MCP) server through the OAuth Client Credentials extension, which lets automated clients authenticate without a user. It currently sends `POST /token` to the authorization server's token endpoint with `grant_type=client_credentials`, its `client_id` and `client_secret`, and `resource=<MCP server URI>`, and then presents the resulting `access_token` as a Bearer token.

The team discovers that the secret sits in an environment file committed to version control. That is one of the places where a secret must never be kept. Because client secrets are long-lived and need no user interaction, an attacker holding this one could pose as the daemon unnoticed until it is rotated.

**First, contain the exposure.** A suspected compromise calls for immediate rotation, in addition to rotation on a regular schedule. The new secret goes into a secrets manager, and the team trims the credential's scope to the minimum permissions required.

**Next, switch formats.** JWT Bearer Assertions, defined in RFC 7523, are preferred when possible. The daemon signs a token with its private key and presents that token as proof of identity, and the authorization server checks the signature against the daemon's registered public key. The assertion carries the typical claims:

| Claim | Meaning | Value here |
|---|---|---|
| `iss` | Issuer | `my-service` (the client ID) |
| `sub` | Subject being authenticated | `my-service` (the client ID) |
| `aud` | Authorization server's issuer identifier, as the only value | `https://auth.example.com` |
| `exp` | Expiration time | Set at signing |
| `iat` | Issued-at time | Set at signing |

After the switch, the daemon's proof of identity is short-lived, and its signing key does not need to be transmitted.